To find out which Messages API rate limits your organization has, the Claude API provides a dedicated listing call. It is an HTTP GET request whose results cover the organization's limits for the Messages API. The operation is named List Organization Rate Limits, and its path is shown here:

```
GET /v1/organizations/rate_limits
```